**Checklist: before and after you share a new Agent Skill**

Use this list once Claude A, the Claude instance helping you author, has drafted the Skill's `SKILL.md`.

**Structure**
- [ ] You have asked Claude A to organize the content more effectively where needed. A sample request: "Organize this so the table schema is in a separate reference file. We might add more tables later."

**Trial with Claude B, a fresh instance that has the Skill loaded**
- [ ] The trial tasks are related use cases.
- [ ] Claude B finds the right information.
- [ ] It applies rules correctly.
- [ ] It handles the task successfully.
- [ ] Every miss has gone back to Claude A in specifics, such as "it forgot to filter by date for Q4. Should we add a section about date filtering patterns?"

**Evaluations**
- [ ] Scenarios are written down, for example as JSON in which `expected_behavior` holds the rubric statements:

```json
{
  "skills": ["pdf-processing"],
  "query": "Extract all text from this PDF file and save it to output.txt",
  "files": ["test-files/document.pdf"],
  "expected_behavior": [
    "Extracts text content from all pages in the document without missing any pages",
    "Saves the extracted text to a file named output.txt in a clear, readable format"
  ]
}
```

- [ ] You have a plan for running them. Nothing built in does so currently, though you can create an evaluation system of your own.

**Team feedback**
- [ ] Teammates have the Skill, and you have observed them using it.
- [ ] You have asked: Does the Skill activate when expected? Are instructions clear? What's missing?
- [ ] Their feedback is incorporated to cover gaps in your own usage patterns.